**Internal standard: JWT-SVID delivery for services that call the Claude API**

*Scope.* This standard covers services in any Anthropic SDK language that authenticate with Workload Identity Federation. A JWT-SVID is the signed token that proves a service's SPIFFE identity, and the SDK exchanges it for an Anthropic access token.

*Default: the file.* Services run spiffe-helper, a sidecar that keeps the JWT-SVID in a file, and point `ANTHROPIC_IDENTITY_TOKEN_FILE` at that file. The team chose this default because it involves the least code and is the option supported by every SDK language.

*Permitted alternative: a token provider.* A service may instead give the SDK a function that fetches the token from the SPIFFE Workload API, provided a Workload API client library exists for its language. Java services are excluded, since the Java SDK takes no token provider. In Python, the function accepts no arguments, returns the JWT-SVID as a `str`, and is wired in like this, where `fetch_jwt_svid` is that function:

```python
import os
import anthropic
from anthropic import WorkloadIdentityCredentials

client = anthropic.Anthropic(
    credentials=WorkloadIdentityCredentials(
        identity_token_provider=fetch_jwt_svid,
        federation_rule_id=os.environ["ANTHROPIC_FEDERATION_RULE_ID"],
        organization_id=os.environ["ANTHROPIC_ORGANIZATION_ID"],
        service_account_id=os.environ["ANTHROPIC_SERVICE_ACCOUNT_ID"],
        workspace_id=os.environ.get("ANTHROPIC_WORKSPACE_ID"),
    ),
)
```

*Freshness.* Both methods supply a current token at each exchange.

| Method | What the SDK does per exchange | Result |
|---|---|---|
| File | Reads the file again | Most recently rotated SVID |
| Provider | Calls the function first | Unexpired SVID |

Reviewers should expect a provider to fetch from the agent socket on each call rather than return a token captured once at startup.